A bad argument value in a Zoom MCP tool call can travel through to the underlying Zoom API and be rejected there. One example is `parent_id` when creating Docs on the dedicated Zoom Docs server. The Zoom plugin's zoom-mcp runbook advises correcting whichever argument holds the faulty value, and it treats such a value as the likely cause of the message `Upstream API returned error status code: 400 ... invalid param`.